Some developers using the Claude Agent SDK see nothing different on or after June 15, 2026: they keep paying as they go, and no Agent SDK monthly credit is given to them. That credit is for eligible users on Claude subscription plans (Pro, Max, Team, and Enterprise). The developers left unchanged are those who run the Agent SDK with an API key from Claude Platform.